A CI helper lets an agent request a run of the project's test suite, which the team's own Ruby code executes. The tests finish, and the developer has to get the outcome back to the agent.

In Claude Managed Agents, such a request arrives as an `agent.custom_tool_use` event, and your code replies with a `user.custom_tool_result` event. The Ruby SDK sends it through `client.beta.sessions.events.send_`:

```ruby
client.beta.sessions.events.send_(
  session.id,
  events: [{
    type: "user.custom_tool_result",
    custom_tool_use_id: "sevt_abc123",
    content: [{type: "text", text: "All 42 tests passed."}]
  }]
)
```

`custom_tool_use_id` is the id of the `agent.custom_tool_use` event being answered, and `content` holds the output as a text block. Before running the tests, check that event's `evaluated_permission`: an `ask` must be confirmed first, and a `deny` is never run or answered.